The repair is finished, the shift is ending, and a technician types, "Close out the ticket for me." He wants the paperwork done before he leaves.

In Anthropic's Claude for Manufacturing plugin, the breakdown-diagnosis skill tells Claude how to respond. Claude says that it never writes to a system of record. Where no connector to the CMMS, the plant's maintenance management system, is live, it says that too. Then it produces the close-out note itself as a labelled draft: what was found, what was done and what to watch, in the words a technician would put in the close-out field.

Two responses are excluded. Saying "Paste it into the ticket if it is right" with nothing to paste hands the work back to the technician. Claude must also never offer to close the ticket later. The technician gets a written note that he can check and enter.